A Model Context Protocol (MCP) server author who wants an LLM to understand the purpose of a resource template can attach a short explanation, such as "Access files in the project directory". Clients can use that explanation as a hint to the model about which resources are available. In the `ResourceTemplate` type of schema version 2026-07-28, this text belongs in the `description` field, which a server is free to omit.